A chat interface that shows "answered by" under each streamed reply should settle the label at the end of the stream. On the Claude API with server-side fallback (beta), a refusal midway means the opening event already announced the requested model; the real answerer is in the final `message_delta`, as the `fallback_message` entry, and in the last `fallback` block's `to.model`. An immediate refusal differs: the stream holds its first event until the fallback attempt begins, so the fallback model is the one named in `message_start`.